**Codebase audit: locating agent loops before a move to Claude Managed Agents**

An organization with services in several languages may have more than one hand-written agent loop. Claude Managed Agents (beta) is managed infrastructure that replaces most of such a loop, so an audit starts by finding every place that calls the Messages API repeatedly, runs tools and appends the results to a history.

*Step 1: search for the call.*

| Language or interface | Messages API call |
| --- | --- |
| Python | `client.messages.create()` |
| C# | `client.Messages.Create()` |
| Go | `client.Messages.New()` |
| Java, Rust | `client.messages().create()` |
| PHP | `$client->messages->create()` |
| CLI | `ant messages create` |
| HTTP | `POST /v1/messages` |

*Step 2: mark removable code.* Around each match that sits in a loop, tag the lines that keep the conversation history, execute tools that have a built-in equivalent, provision a sandbox for code the agent generates, or decide that the work is finished. Those four jobs move to Managed Agents.

*Step 3: record web tool settings.* Where a loop passes web search or web fetch options on every request, note the values. In Managed Agents they are set one time, on the `web_search` and `web_fetch` entries of the agent toolset's `configs` array (`Configs` in C# and Go). The four fields that carry over are `allowed_domains`, `blocked_domains`, `max_content_tokens` and `user_location`. Java and PHP spell them `allowedDomains`, `blockedDomains`, `maxContentTokens` and `userLocation`; C# and Go use `AllowedDomains`, `BlockedDomains`, `MaxContentTokens` and `UserLocation`.

*Step 4: flag what cannot move.* Report any web tool use of `max_uses`, `citations` or `cache_control`, because Managed Agents does not offer these three fields.